A strategy analyst at a retailer is preparing a study of a country her company hasn't sold in before. She wants to pull Euromonitor research into Claude for it and asks what has to be in place before she starts.

The Euromonitor Passport connector has two requirements. First, she needs an active Euromonitor Passport subscription, and it must cover the industries and geographies she intends to query. Since her project concerns a new country, she should confirm that this country and her retail category are included. Second, she needs approval from her Claude workspace administrator to enable the connector, but only if her organization's policies require it. Her practical steps are to check the subscription's coverage, then find out whether company policy calls for administrator sign-off and request it if so.